**Can I dodge Claude Code's auto mode approval prompts by moving to plan mode? Our sessions don't get the server's checks.**

Plan mode isn't a dependable way out. In Claude Code sessions without the server's auto mode checks, plan mode shows the same approval prompts or denials whenever it uses auto mode's checks. To avoid them, switch permission modes; at the Claude Code prompt, `Shift+Tab` does that. If Claude Code offers accept edits mode, be aware that it has no safety check. For non-interactive `-p` runs and for Agent SDK runs, you can use `dontAsk` mode together with allow rules instead.